**Seven product tasks, seven commands**

Seven recurring product management tasks each have a command that starts them:

- Spec writing: `/write-spec`
- Roadmap changes: `/roadmap-update`
- Stakeholder status reports: `/stakeholder-update`
- User research synthesis: `/synthesize-research`
- Competitor analysis: `/competitive-brief`
- Product metrics analysis: `/metrics-review`
- Idea exploration: `/brainstorm`

This set of seven makes up the full command list of the Product Management plugin that Anthropic publishes on GitHub in anthropics/knowledge-work-plugins.